Idle cleanup is turned off before a database restore of self-hosted Claude Managed Agents, and returning the deployment to service includes checking when it's safe to turn it on again. Scheduled deployments are the other item on that list. If you paused any, the people who created them decide which ones resume: ask those creators to unpause the scheduled deployments they still want. Both tasks follow the test session that confirms an agent can run a command.